**10x customer growth at an AI agent platform**

A tenfold increase in customers is a headline figure in one of Anthropic's Claude Platform case studies. The 10x customer growth is counted from the point when the company made Claude Sonnet 3.5 the default model behind its AI agents. That company is Lindy, whose automation platform lets businesses build agents that work alongside human teams.